An agency sells a marketing-copy tool built on Claude Sonnet 5.5 and charges clients for usage. Its ledger assumes that one API call equals one run on one model. That assumption breaks once the team lets the API retry refused requests on other models.

The feature in play is server-side fallback, in beta on the Claude API under the header `server-side-fallback-2026-07-01`. A request with a `fallbacks` list can involve several attempts, meaning runs on individual models: the requested model first, then up to three listed entries with one attempt apiece. Each attempt has its own billing, and the response reports it.

The ledger should therefore take its cost data from what the response reports for the attempts. Two details affect the team's estimates. Each attempt's `max_tokens` caps only that attempt's output, and the fallback model can't read the first model's prompt cache.